**Q: Our GC skims everything. How is the open-gaps report from the regulatory-legal plugin laid out, and is there a summary near the top?**

There is. The status report template, Mode 2 of the gap-surfacer skill in Anthropic's claude-for-legal repository, begins its content with a bottom line that says how many gaps need action by what date and names the top 3. Items are then grouped in this order: 🔴 Overdue, 🟠 Due in <30 days, 🟡 Open, 👀 Watch items, In progress, and Recently closed, which lists the last 5 with their resolution. Below those groups come three summary lines: the oldest open gap with its age in days, a breakdown of gaps by owner, and the number of owner notifications sent against the total number of gaps.